Quoting a cost lever's maximum saving on Claude API spend as a dollar range requires a specific kind of evidence, namely the usage and cost reports. With them in hand, the figure for each lever is given as a range of dollars and not as a percentage or a rough size bucket. So that nobody mistakes it for an estimate, the range is tagged with the label `measured`.